Routine roster upkeep for an Anthropic organization can be done at the command line through the Claude Admin API. Members and invites are distinct resources, at `/v1/organizations/users` and `/v1/organizations/invites`, and their verbs differ: a member is removed, while an invite is deleted. The `ant` CLI commands are `ant beta:organization:users list|update|remove` for members and `ant beta:organization:invites create|list|delete` for invites.